**Q: I want to expose a numeric tool argument as an HTTP header in MCP. It's typed `number` in my schema. Will `x-mcp-header` work on it?**

No, parameters of type `number` are not permitted. The `x-mcp-header` annotation, which mirrors a tool parameter into an HTTP header on the Streamable HTTP transport, has type limits in the Model Context Protocol (MCP) specification version 2026-07-28: it MUST only be applied to parameters of primitive type integer, string or boolean.

If your argument is really an integer, its values MUST fall within the safe range for IEEE754 double-precision floating point, −2^53+1 to 2^53−1. Placement is restricted too: the annotated property MUST be statically reachable from the schema root.